**Q: Since the Prompt Engineering Interactive Tutorial comes from Anthropic, I assume the Bedrock edition follows an Anthropic code of conduct?**

It follows Amazon's. The contributing guidelines for the Amazon Bedrock edition, in the anthropics/courses GitHub repository, state that the project has adopted the Amazon Open Source Code of Conduct, published at https://aws.github.io/code-of-conduct. For more information there is a Code of Conduct FAQ at https://aws.github.io/code-of-conduct-faq. If neither page covers what you want to raise, additional questions or comments can be emailed to opensource-codeofconduct@amazon.com, which is the contact address that the guidelines give for the code of conduct.